When one responder handled most incidents across failure classes, Anthropic's oncall-kit wants this raised as a matter of team resilience, with wording like "routing currently depends heavily on one responder; do you want the tree to distribute this?" Claude must neither comment on the person nor reroute around this bus-factor finding. The check happens while Claude compares CODEOWNERS or module ownership with actual responders per class, leaving mismatches for the Phase 2 Interview. That comparison yields the proposed routing tree for `ONCALL.md`, a Phase 1 step of the `oncall-setup` skill.